**How do I get the pairing code out of Slack for Claude Tag?**

A Slack workspace admin adds the Claude app from the Slack Marketplace and generates the code. Pick a channel that has no guests and belongs only to this workspace, since Claude Tag can decline to reply in guest channels. Invite Claude, which posts a short welcome:

```
/invite @Claude
```

Then send this as a new message with no other text:

```
@Claude connect
```

Claude answers with a one-time pairing code visible only to the sender. The code is single-use and expires 15 minutes after generation, so the Claude organization's Owner, who redeems it, should be online at the same time.